Professor Joseph Powell of the Garvan Institute of Medical Research offered a personal forecast in Anthropic's customer Q&A about the institute. He said the acceleration gained through the intersection of genomics and AI had made him confident that, by the time his son is an adult, effective treatments will be available for the vast majority of diseases that affect society today. His son was in primary school when Powell spoke.